"Since We Last Met" is the third numbered part of the `/pre-meeting` prep document in Anthropic's Claude for Financial Advisors plugin. The fictional Miller demo explains that on a real client its open items come from the CRM task list and its correspondence comes from email. In the sample, the content is a table with three columns: Item, Owner and Status.